A new issue in the JIRA-like Canopy app cannot be created without a summary: that input is auto-focused, required, and validated with inline errors. The user picks Story, Bug, Task or Sub-task as the type, can leave priority at its default of Medium, may tick "Create another", and can submit by pressing Cmd+Enter. The form is the 500px-wide create-issue modal specified in `prompts/canopy/BUILD_PLAN.md`, the Canopy build plan in Anthropic's archived anthropics/riv2025-long-horizon-coding-agent-demo repository on GitHub.